backup-policy-creation, one of the skills in the Eon plugin for Claude, guides users through creating a backup policy in Eon. It covers four pieces of the process: choosing the policy type, defining the resource selector, configuring schedules with vaults and retention, and submitting the create request. The plugin that contains it is listed in the Claude marketplace as the Eon MCP server.